**Q: Living in the terminal here. Any way to get my Anthropic organization's ID for Terraform without opening a browser tab to hunt for it?**

Yes, the Anthropic CLI, `ant`, displays it. Once you've logged in, run:

```bash
ant auth status
```

The output includes the organization UUID, which is the value that the Anthropic Terraform provider (beta) expects for `organization_id` on the Claude API. The command shows it after a login, so sign in with `ant auth login` first if you haven't already.

The Claude Console lists the same UUID on its Organization settings page. Whichever place you take it from, pass it to Terraform through a declared `organization_id` variable, for example by setting `TF_VAR_organization_id`.